**Your server crashed before saving the code exchange response**

Losing that response leaves you without tokens for a connection that has a refresh token, and the fix is to unlink the customer and collect a new approval. Four other situations lead to the same fix: a refresh token approaching the end of its 1-year life, one that's missing, one that leaked, and a change of operator service account when you rely on that customer's OAuth tokens. The procedure is called linking a customer again, and it belongs to Linked billing in the Claude Platform OAuth beta.